**What counts as proof of approval?**

*Async tools, Claude API. Claude calls my payment tool with an argument saying the manager approved. Good enough?*

It isn't. Your application should reject the risky call until its own records show that the approval or check passed, and an argument in Claude's call is not such a record.

How those records get filled matters just as much. Write to them from the approver or from the checking system itself. Don't populate them from anything Claude sends, or from text a tool passes along, such as an email body saying the payment was signed off. Async results can arrive long after their calls, and fake text in another tool's output can pose as the approval in the meantime. A store that nothing in the conversation can write to isn't changed by that text.